**What should the tools part of a nonprofit's AI policy say, beyond "use Claude"?**

Claude Academy's nonprofit tutorial asks the "which tools" section to do three jobs. It sends staff to the organization's Claude account instead of personal AI accounts. It names the connectors and skills that are on and tells staff to use them, since most of the time savings come from there. And it states whether memory is on.

The example, written for the fictional Riverbend Community Services, lists Google Drive and Gmail as connected and encouraged and marks Salesforce as "not yet." It leaves a blank for your list of skills and suggests starting with the one staff asked for most. Staff must ask the policy owner before connecting anything else.